**Q: I'm new to managing Claude Desktop. We get no EDR install events at all, not even failures. When does the app simply send nothing?**

Claude Desktop sends no EDR (endpoint detection and response) install record to your OpenTelemetry collector in three cases:

1. Claude's virtual machine fails to start.
2. The managed configuration key `workspaceVmEdrPackagePath` isn't set. Before Claude Desktop 19.28495.0, this key is named `coworkEDRIntegration`.
3. The key's name is misspelled in the managed configuration.

None of these produces a `lam_vm_edr_extension_install_failed` event, so a typo in the key shows up as silence. Check the spelling, check which name your version uses, and confirm that the VM starts. Also confirm that `otlpDesktopLogLevel` isn't `off`.